An IT administrator at a publishing house keeps an Admin API key in his secrets vault and plans to use it in a new script. The script should change the role that a translation pipeline's service account holds in one workspace.

That credential will not work. The Claude API endpoint for the job is Update Service Account Workspace Member, in the beta organization API, and it does not accept Admin API keys. It requires an OAuth access token that carries the `org:admin` scope. There are two ways to get one. The first is to log in with this command:

```bash
ant auth login --scope org:admin
```

The second is a workload identity federation (WIF) rule. Whichever he picks, he sends the token in the `Authorization: Bearer` header of his request to `POST /v1/organizations/workspaces/{workspace_id}/service_accounts/{service_account_id}`.